`client.beta.vaults.create` in the Python SDK makes the vault that holds `wag` credentials for workload authorization grants, a request-only Claude Managed Agents beta on the Claude API:

```python
vault = client.beta.vaults.create(display_name="Service accounts")
print(vault.id)
```

Keep the printed ID, since adding a credential requires it. Several agents may use this vault and remain distinct. A `wag` credential says which MCP server to call, not who is calling, so each agent's grant (the JWT that Anthropic signs) carries its own agent ID, and each agent gets its own access token.